To find where an executor model asked for guidance and what came back in a Claude Messages API response, look for a pair of blocks in the assistant content that share an identifier such as `srvtoolu_abc123`. The earlier block records the call and the later block carries the advice in `content`. These are the beta advisor tool's `server_tool_use` and `advisor_tool_result` blocks, shown here for a Claude Opus 5.6 advisor:

```json
[
  {"type": "server_tool_use", "id": "srvtoolu_abc123", "name": "advisor", "input": {}},
  {
    "type": "advisor_tool_result",
    "tool_use_id": "srvtoolu_abc123",
    "content": {"type": "advisor_redacted_result", "encrypted_content": "EqQBCkYIBRgC..."}
  }
]
```